# Worked Example: When a User Wants the Whole AI Policy at Once

Suppose a user runs the `policy-starter` skill from the ai-governance-legal plugin in Anthropic's claude-for-legal repository:

```
/ai-governance-legal:policy-starter "we need an AI policy for our 30-lawyer firm"
```

Claude presents the ten-item scope checklist, and the user answers, "just draft a full policy."

**The pushback.** The skill supplies Claude's reply: "A policy that tries to cover everything covers nothing. Which sections do you want? Here's the checklist." One round of negotiation is fine, and so are two. The skill names drafting without scope as the failure mode.

**The selection.** The user picks 1, 2, 3, 4, 5 and 9: scope, permitted and prohibited uses, approval and review, disclosure, data handling, and review cadence and ownership. Claude is to write those six in checklist order. Section 6, training and certification, stays out; the thought that "a real policy needs training" is not a reason to add it.

**The drafting.** Every chosen part gets a header and scope sentence, rules adapted from cited model policies, inline attribution where a rule comes from a specific document, and closing open questions. An attributed rule looks like this:

```
Attorneys must verify the accuracy of all AI-generated work product before using it in representation of a client `[ABA Formal Op. 512]`.
```

The wording stays plain, because HR, IT and the broader business will read it along with legal.

**The finish.** Claude is told to leave the header, reviewer note and `[review]` flags at full strength, since they mark the document as a draft, and to make no promise of legal sufficiency.